**Decision guide: does Kauneonga fit what you want to do in Claude?**

Kauneonga is a Claude marketplace plugin for working with your answering service from Claude. The questions below compare common needs with what its listing describes.

**Do you want to see what messages your answering service has for you?** Checking your messages is the first task that the Kauneonga listing names, so this need is covered.

**Do you need to keep track of what comes after a message?** The plugin lets you set up follow-up To Dos from Claude.

**Has the on-call person changed?** Updating who's on call is within the plugin's stated scope.

**Is the same person still on call, but to be contacted differently?** Kauneonga also lets you update how on-call people are reached, so this case is covered as well.

**Do you have a client portal login of your own?** The listing describes the plugin as working "with your own client portal login." That login is what you use for messages, To Dos and on-call changes alike.

**Does it matter to you who built the plugin?** The maker is Kauneonga LLC. The listing in the Claude marketplace marks the plugin as Anthropic verified, which means two names appear on it in different roles: Kauneonga LLC as the maker, and Anthropic in the verification label.

If your need is reading answering service messages, creating follow-up To Dos or adjusting on-call details, and you hold your own client portal login, it matches what Kauneonga LLC's plugin is described as doing.